**Q: If I turn down the edit that `/claude-api hillclimb` proposes, does that round just vanish from the history?**

No. With `approve_each_round` set, the hill-climbing loop (change a Claude-powered app, re-run a fixed eval, repeat) shows you the round's diff plus a one-line rationale and waits for your yes before any eval cases run. Saying no makes it count as a reverted round, and the reason you gave is written into that round's `change.md`. So if you reject a system prompt rewrite because it drops a rule you want kept, that objection is on record alongside the other rounds.